**Q: I've been writing API clients for years and like strict enums. Is it safe to reject anything outside the listed values when parsing plugin marketplaces?**

Not for three fields. In responses from List Plugin Marketplaces (`GET /v1/organizations/plugin_marketplaces`), part of the Claude API's beta Plugins API for Claude Enterprise organizations, `source`, `sync_status` and `default_installation_preference` can each carry a value outside its named list. When the stored value is one the API doesn't yet name, it is returned as stored. A parser that accepts only `required`, `auto_install`, `available`, `not_available` or null for `default_installation_preference` would fail on such a marketplace. Parse all three as open strings with a fallback branch, and allow null for `sync_status` and `default_installation_preference`.